A computer science student is writing her first script for Claude Code to run automatically before file writes. She is stuck on a basic question: how does the script learn which file is involved, or what event started it?

Such a script is a hook, and all Claude Code hooks receive JSON via stdin with session information and event-specific data. Common fields include `session_id`, `transcript_path`, `cwd`, `permission_mode` and `hook_event_name`. Tool-related hooks additionally receive `tool_name` and `tool_input`.

A bash script can capture stdin and pull fields out with jq:

```bash
INPUT=$(cat)
TOOL=$(echo "$INPUT" | jq -r '.tool_name // "n/a"')
EVENT=$(echo "$INPUT" | jq -r '.hook_event_name // "n/a"')
```

With this data her script can make an informed decision about how to respond. The tool's parameters come in `tool_input`.